A consultant named Ravi is writing an onboarding script that adds, checks, changes and removes the TSP accounts attached to individual Zoom users at a client firm. He needs a permission for each step. The granular scopes reference in the Zoom plugin, a partner-built plugin in anthropics/knowledge-work-plugins, lists five endpoints for a user's TSP accounts:

```
Add      tsp:write:tsp_account
Get      tsp:read:tsp_account
Update   tsp:update:tsp_account
Delete   tsp:delete:tsp_account
List     tsp:read:list_tsp_accounts
```

Every one also has an `:admin` and a `:master` variant, such as `tsp:write:tsp_account:admin` or `tsp:read:list_tsp_accounts:master`. Ravi should watch the last row: listing a user's accounts uses the resource `list_tsp_accounts`, while fetching a single account uses `tsp_account`, although both are `read` actions.